The Google Cloud project defines a resumption token's scope on Claude Models on Google Cloud (Google managed). A resumption token is the value that Resumable Messages, a beta feature, returns so that a later request can continue a stopped turn. The general rule limits a token to the organization and workspace that received it. On this platform the project stands in for both, so a token works only in the project it was issued to.